**Creating versus updating a manual case in TestDino**

The `testdino-manual-tests` skill, part of the TestDino plugin in the anthropics/claude-plugins-community GitHub repository, gives Claude different guidance for writing a new manual QA case and for changing an existing one.

| | Creating a case | Updating a case |
|---|---|---|
| Tool | `create_manual_test_case` | `update_manual_test_case` |
| Main rule | Confirm or resolve the target suite first | Preserve existing fields |
| What to send | Steps, preconditions and postconditions, when the user provides them | Only the fields that should change |

For a new case, the destination suite has to be settled before anything else, and the content depends on what the user supplied. For an update, the instruction is to keep the call narrow. If a user wants one case's steps rewritten, the steps are the field to change, and leaving out the other fields is how the skill says to preserve them.

A further instruction concerns format. The payload is the data sent to a tool on the TestDino MCP server, and when that payload requires arrays, fields like tags are to be sent as structured arrays.

These two tools sit among six that the skill covers. The remaining four are `list_manual_test_suites`, `list_manual_test_cases`, `get_manual_test_case` and `create_manual_test_suite`. The first finds a destination suite, the next two inspect existing cases, and the last is the edit tool for adding a new suite.